**Q: If Claude.ai has no subagents, who actually runs my test prompts under skill-creator, and can I trust the results?**

Claude runs them itself. No subagents means no parallel execution, so the skill-creator skill (anthropics/claude-plugins-official) tells Claude to handle test cases one at a time: for each one, it reads the skill's SKILL.md and follows those instructions to accomplish the test prompt. Baseline runs are skipped, and Claude just uses the skill to complete the task as requested.

The skill admits the limits of this approach. It calls the method less rigorous than independent subagents, because Claude wrote the skill and is also running it, so it has full context. It still describes the exercise as "a useful sanity check" and says that the human review step compensates.